A freelance developer is wiring a book club site so members can join the monthly discussion in the browser. She knows the page needs credentials from her server before joining, but not what that request looks like.

The `zoom-meeting-sdk-web` skill in the partner-built Zoom plugin shows it in its example for Component View, the embeddable option of the Zoom Meeting SDK for Web:

```ts
const sigRes = await fetch('/api/signature', {
  method: 'POST',
  headers: { 'Content-Type': 'application/json' },
  body: JSON.stringify({ meetingNumber, role: 0 }),
});

if (!sigRes.ok) throw new Error(`signature_fetch_failed:${sigRes.status}`);

const { signature, sdkKey } = await sigRes.json();
```

The page POSTs `{ meetingNumber, role: 0 }` as JSON to `/api/signature`, a sample backend endpoint. A response that is not ok raises an error carrying the status code. Otherwise the code reads `signature` and `sdkKey` and passes both to `client.join()`.